A nightly shell script for a translation pipeline records which Claude models are available, opting in to a beta through a command-line flag. The operator upgrades the `ant` CLI to version 2.0.0, the first release to use Claude API version `2026-10-21`, and has to revise that line.

The `ant models` commands no longer take `--beta`. Sending beta headers with a Models request is now the job of the `ant beta:models` commands, where the flag keeps its name:

```bash
# Before
ant models list --beta "$BETA"

# After
ant beta:models list --beta "$BETA"
```

Only the command name changes, from `models` to `beta:models`. The SDKs make the matching change: their non-beta Models methods drop `betas`, and the same methods on `client.beta.models` accept it.